# Briefing: what stays fixed when a Medicaid payer is onboarded

**Context.** The fraud-detection skill in the healthcare plugin of anthropics/healthcare screens claims with deterministic detectors, among them checks against NCCI PTP/MUE edits. When the first step of the skill's `SKILL.md` finds no claims database, or a user points at raw claims data, Claude turns to `LOAD-CLAIMS.md`, which maps the payer's claims into the skill's canonical schema in `claims-schema.sql`.

**The schema only grows.** Extension is additive. If a payer's data carries a field that detectors could use and the schema doesn't have it, Claude proposes `ALTER TABLE … ADD COLUMN …`. The guide's examples of such fields are `place_of_service`, `taxonomy_code` and `drg`. The new column is appended to `claims-schema.sql` together with a comment, and the addition is noted in the payer's `mapping.md`, the file that records how each canonical column is filled. The guide's instruction for existing columns is "Never rename or drop", and its reason is that detectors depend on the names.

**Medicaid routing is an argument, not a column.** The NCCI detectors D1, D2 and D11 are pointed at the Medicaid MUE/PTP tables by the `lob` (line of business) argument. No per-claim column makes that choice.

**State policy comes from the customer.** Coverage policy specific to a state's Medicaid program, such as state plan amendments and fee schedules, is a per-customer feed. The skill does not ingest it from a public source.